Being on call for homemade plumbing has worn out the lone engineer at a wedding-photography marketplace. His gallery-sorting assistant depends on code he wrote to call the model, execute whatever tool it asks for, feed back the result and repeat. He wants to say what the assistant does and stop operating that cycle.

That cycle is the agent loop, and Claude Managed Agents takes it over. The product is hosted: Anthropic runs the loop and provisions a sandboxed container per session, where the agent's tools execute. The engineer supplies an agent config (tools, skills, model, system prompt) and an environment config (the sandbox). Each sorting run is a session.

If he later needs the tools to execute on a machine of his own, a `self_hosted` environment is the option: tool execution moves to his own worker.